A customer-support platform routes simple tickets to Claude Haiku 4.5 and hard ones to Claude Opus 5.6 through one shared code path. The engineers see earlier reasoning retained on one route and absent on the other, with identical request code.

The difference comes from per-model defaults on the Claude API. With no thinking strategy in the request, Claude Opus 4.5 and later keep all prior thinking, while Claude Haiku 4.5 and earlier keep thinking only for the turn in progress.

The `clear_thinking_20251015` strategy overrides those defaults. It belongs to context editing, a beta feature enabled by the header `context-management-2025-06-27`, and it manages `thinking` blocks from earlier assistant turns. Code that runs across multiple model classes should include this strategy and set `keep` explicitly. For the support platform, that means the shared code states its own thinking policy on both routes.